Once the code is saved, one terminal command sends the question and prints Claude's answer in each language of the Claude API quickstart. For Go code kept in `main.go`, that command is `go run .`, including the dot. For C# code kept in `Program.cs`, it is `dotnet run`. A Python user of the Anthropic SDK types `python quickstart.py`, and a TypeScript user launches the file through `tsx` by typing `npx tsx quickstart.ts`.